`CLAUDE_CODE_MAX_SUBAGENT_SPAWN_DEPTH` and `CLAUDE_CODE_MAX_CONCURRENT_SUBAGENTS` are environment variables that act as deterministic caps on subagents (helper agents) in Claude Code and the Claude Agent SDK. They cap spawn depth and concurrency respectively. The Agent SDK's `max_budget_usd` option, spelled `maxBudgetUsd` in TypeScript, caps spend. These limits matter for Claude Opus 5, which delegates more readily than prior models. Older Claude Code versions do not include them, so update Claude Code and any pinned SDK version before directing a harness at Claude Opus 5.